# Troubleshooting unattended `claude -p` runs in Claude Code

`claude -p` runs Claude Code non-interactively, often from a script with nobody watching. These four symptoms have known causes.

**Shell commands start failing partway through, but the session is still alive.** Check whether something deleted the working directory. A `claude -p` or Agent SDK session survives that deletion and keeps running. When a turn begins while the directory is missing, Claude Code emits a warning message in `stream-json` output (the newline-delimited JSON format), and shell commands fail until the directory exists again.

**`aws` or an SSH-signed `git commit` fails.** This can happen when the Bash sandbox is on. From Claude Code v2.1.341, the sandbox hides common credential locations by default. Retrying the command outside the sandbox may need approval, and with no one present to approve it, the retry is denied. Set up access to the credentials on the machine that runs the script.

**Stderr shows a warning about stdin, yet the run continued.** Claude Code couldn't read standard input, for example because the launching process disconnected its end. It prints the warning and proceeds with the prompt from the command line.

**The `result` field holds only a brief follow-up.** With `--output-format json`, background work can start another turn, and `result` then carries only the last turn's text. In Claude Code v2.1.353 or later, the earlier answer is in the `earlier_results` array, which appears only when Claude answered in an earlier turn. This command uses jq, a JSON processor, to print the earlier answers first and the last turn's text after them:

```bash
claude -p "Run the test suite in the background and report the result" \
  --allowedTools "Bash" \
  --output-format json \
 | jq -r '.earlier_results[]?, .result'
```